**Which follow-up should you send after Claude Cowork delivers a board deck?**

The first deck that Claude Cowork builds from your connected tools is a draft for you to direct. Three follow-up prompts address three different needs.

**If the deck is longer than your slot, tighten it.** Fourteen slides is more than most board slots hold, and cutting is easier when the Excel data appendix can absorb the detail.

> Cut the deck to ten slides without losing the argument. Fold the engineering velocity detail into the appendix, merge the churn slides, and keep the revenue reconciliation slide intact. Update the speaker notes to match.

**If board members care about different things, pre-brief them.** Claude already holds the quarter's full context, so it can draft a Slack message for each person. In Claude Academy's example, the CFO gets the revenue reconciliation and Apex economics, the product lead gets consolidation impact and engineering velocity, and the customer advocate gets the churn story and NPS data. The prompt ends: "Personalize each one — don't just cut the same deck three ways."

**If you expect hard questions, stress-test the narrative.** The toughest questions tend to come from data you glossed over, and Claude has read all of the sources.

> You've seen all the raw data. Play devil's advocate — what are the three toughest questions the board could ask about this quarter, and where is our narrative weakest? Then update the speaker notes with how to handle each one, citing specific data points from the appendix.